The architect of a museum's collection-cataloging tool is drawing a diagram with three boxes: agent server, tool execution and storage. He needs to know which boxes belong inside the Kubernetes cluster, and whether it matters that the museum's cluster isn't on Google's cloud.

With self-hosted Claude Managed Agents, two boxes go inside. The release archive holds two Helm charts, `cma-server` and `cma-sandboxes`, and together they run the whole stack on the cluster. The first runs the servers, and the second runs a dispatcher and the sandbox pods where tools execute. Storage goes outside, because the PostgreSQL database is part of neither chart.

The install steps are written for Google Kubernetes Engine (GKE). His cluster follows the same steps, though the cluster prerequisites and a few chart values differ from the GKE ones.